**Q: How many tools does Planning Center give Claude, and how are they organized?**

The Planning Center listing in the Claude marketplace names 24 tools. Their names sort into two families by prefix. Five start with `groups_`, such as `groups_events` and `groups_memberships`. The other nineteen start with `people_`, such as `people_search`, `people_households` and `people_notes`. The people family is much the larger of the two, and no listed tool carries any other prefix. These tools belong to the connection that lets users interact with their ministry data through natural conversation, in which each user connects with their own account and Claude sees only what that user's Planning Center permissions allow.